**So once the company research step of the initiating-coverage skill is finished, what happens to that document? Does anything later in the workflow actually use it?**

It has four uses in the initiating-coverage skill from Anthropic's financial-services repository. First, the Task 1 (Company Research) document works by itself as a standalone company analysis. Second, it is an input to Task 2, Financial Modeling, where it provides business context for the projections. Third, Task 4, Chart Generation, draws on it for the data behind company and competitive charts. Finally, it is the foundation for Task 5, Report Assembly, where what the skill calls the Company 101 sections are copied verbatim, meaning that the Task 1 wording carries over unchanged.